**Q: Fastest way to get Claude Code running in GitLab CI?**

The quick setup for Claude Code for GitLab CI/CD (beta) takes two steps.

1. In GitLab, open **Settings** → **CI/CD** → **Variables** and add `ANTHROPIC_API_KEY`. Make it a masked variable, and mark it protected as needed.
2. Add one Claude job to `.gitlab-ci.yml`, the file that defines your pipeline. The job installs Claude Code and runs the `claude` command.

This path uses the Claude API. Running on Amazon Bedrock or Google Cloud's Agent Platform needs its own authentication and environment setup, and the manual setup is the one recommended for production.